The deploy job for a retailer's internal help-desk bot turns red whenever someone reruns it. The failing step adds a credential and a domain entry to a Claude Tag Bundle, and on reruns both calls come back with status `409`.

This is how the Claude Tag API reports that the item is already in place. The API is a beta limited to Claude Enterprise organizations and manages Claude Tag in Slack. Adding an identical credential or domain entry a second time creates no duplicate. The credential call returns `409` with `credential_already_exists`, and the domain call returns `409` with `domain_already_exists`.

The job should read `error.details.error_code` and treat those two codes as "already added" on a rerun. It should not swallow every `409`, since a request can also get a `409` conflict error when another caller changes the same setting or Bundle instructions while it runs.